When streaming from the Claude Messages API over raw HTTP, a client can learn the message's ID at the very beginning. The `id` value (`msg_...`) is inside the `message` object of the `message_start` event. The client also learns when a new block begins, which `index` it has and what kind it is, from a payload like this one:

```json
{"type":"content_block_start","index":0,"content_block":{"type":"text","text":""}}
```

The event that announces a block this way is `content_block_start`.